`client.withOptions({ authToken })` in the Claude API TypeScript SDK v1 returns a copy whose credential is the token, with no `apiKey: null` needed. Python SDK v2 does the same in `copy()` and `with_options()`, whichever kinds the old and new credentials are. Python also drops any base URL and headers that came from the old credential's config or profile and applies the new credential's. A base URL that you passed yourself survives.

```typescript
const tokenClient = client.withOptions({ authToken });
```